**Why don't I get a suggested next prompt after every turn?**

*I'd like to show a "what you might type next" hint in my TypeScript Agent SDK app. Sometimes a suggestion arrives and sometimes it doesn't.*

Gaps are expected. `SDKPromptSuggestionMessage` is emitted after a turn under two conditions: the `promptSuggestions` option is enabled, and Claude Code generated a suggestion for that particular turn. Claude Code skips suggestions on some turns, so your UI shouldn't block waiting for one. When the message does arrive, its `type` is `"prompt_suggestion"` and the predicted next user prompt is in the `suggestion` string.

```typescript
if (message.type === "prompt_suggestion") {
  console.log("Suggested next prompt:", message.suggestion);
}
```